**When multiple breakpoints are actually required in Claude prompt caching**

Extra cache breakpoints, beyond the first `cache_control` marker in a Claude API prompt, are needed in three situations only:

- A growing conversation has moved the breakpoint 20 or more blocks past the last cache write, which leaves the prior entry outside the lookback window.
- Sections change at different frequencies and should be cached independently, as with system instructions that rarely change and RAG (retrieval-augmented generation) context that changes daily.
- Cost optimization calls for explicit control over what gets cached.

Outside these cases, one breakpoint generally suffices.